**Claude Code message: "Can't open — this session is running in another terminal"**

This message appears when you open a stopped session's row in Claude Code's agent view and a process other than a background session has the conversation open. Examples are a `claude -p` run or a terminal where you resumed the conversation. The row also displays `Open in a terminal`. You can continue the conversation where it's running. To open it from agent view instead, exit that process or let it finish, and then try again.